**Q: If my agent is well secured and its inputs are filtered, I can skip checking what it sends out, right?**

No. According to Anthropic's "Zero Trust for AI agents" guide, even well-secured agents can be manipulated into generating outputs that can potentially expose credentials, reveal confidential information, or enable social engineering attacks. Good security around the agent does not remove that risk, so the guide lists output filtering as a control of its own. Output filtering inspects what an agent produces, and its purpose is to prevent agents from leaking sensitive data or producing harmful content. The guide defines it at three tiers: scanning for sensitive data patterns at Foundation, semantic analysis before delivery at Enterprise, and human approval of high-risk actions at Advanced.